Priya looks after her company's Claude organization. A colleague messages her: "I asked for a higher spending cap. Did anything happen with it?" He includes the ID of his request, and Priya wants the record for that one item.

The Claude API has an endpoint for this, Get Spend Limit Increase Request. It retrieves a single spend limit increase request, and Priya calls it with the GET method:

```
GET /v1/organizations/spend_limit_increase_requests/{spend_limit_increase_request_id}
```

She replaces the placeholder at the end of the path with the ID her colleague sent. The host is `https://api.anthropic.com`. What comes back is one `SpendLimitIncreaseRequest` object describing that request, and the example response includes a `status` field, which is the part her colleague is asking about.